A genealogy assistant runs archive searches that report back later, and its sessions grow long enough to need shrinking. The developer has to pick a way to shorten them on the Claude Messages API.

There are two compaction methods, and they treat async tools differently:

- **Compaction at a token threshold** is a `context_management` edit. It works with async tools.
- **Compaction on demand** uses the `compaction` parameter. If `messages` contain a running result (`status: "running"`) or a late result (a further result for the same call), the request returns the 400 error `` `compaction` cannot be used with a running or late `tool_result` ``. This holds even after every call has ended.

The threshold method therefore suits these sessions, with one exception: the API rejects it when `messages` already contain a `compaction` block that compaction on demand returned.